**Questions about clients and tests for workload authorization grants**

A self-hosted Claude Managed Agents deployment signs workload authorization grants, which are JWTs, and exchanges them at an OAuth authorization server for access tokens to MCP servers. These questions come up for the authorization server's administrator.

*Is a registered client mandatory?* Only if your server requires one. In that case, register it with `private_key_jwt` under the deployment's key set. Choose an ID other than the deployment's issuer URL, and allow the JWT bearer grant type alone.

*What does the client assertion contain?* Your issuer URL is its `aud`, and its `exp` is 150 seconds after its `iat`. Accept each `jti` a single time.

*Do the operator's tests prove that my setup is complete?* No. They try only the `agent_id` and `scope` checks, expecting `invalid_grant` and `invalid_scope`. Everything else has to be confirmed in your configuration. Also make sure that a self-signed grant, or a self-signed client assertion, is rejected on its signature.

*How do I know which agent sent a grant?* Read `iss` and `agent_id` together and match them to an agent that the operator listed for you. Avoid `sub`, which can change, and avoid any claim that agents share.

*My server also handles the deployment's single sign-on. Does that matter?* Yes. Get the `audiences` of the deployment's `auth.issuers` entry and make sure that agents' tokens never carry them. Without that separation, an MCP server could call the deployment's API.